Dana runs IT for a 40-person marketing agency on a Claude Team plan. Her staff keep pasting web pages into Claude Cowork by hand, and she wants Claude to visit the sites itself.

Cowork gives Claude two routes to the web. One is the built-in browser, a browser that is part of the Claude Desktop app. The other is Claude in Chrome, an extension that lets Claude work in each person's own Chrome browser. Organization-level browser controls for Cowork are available on Team and Enterprise plans, so Dana's agency has them. The two options are not an either-or choice for the organization: it can enable just the built-in browser, just Claude in Chrome, both, or neither.